**RTMS for Zoom webinars: what is covered**

RTMS for Zoom webinars treats panelists and attendees differently, according to the Zoom plugin's RTMS webhooks reference. Full audio/video streams are available for panelists. Attendees are view-only participants, and their individual streams may not be available. The reference lists two further limits: practice sessions are not documented for RTMS, and Q&A and polls are not exposed via RTMS.